`ValidateArchive` and `ValidateRepository` are the two validation methods on `client.Organization.PluginMarketplaces` in the Anthropic Go SDK. `ValidateArchive` sends POST /v1/organizations/plugin_marketplaces/validate_archive, and `ValidateRepository` sends POST /v1/organizations/plugin_marketplaces/validate_repository. Each takes a context and its own body struct, with no marketplace ID argument, and each returns `*anthropic.PluginMarketplaceValidationReport` and an error.

```go
client.Organization.PluginMarketplaces.ValidateArchive(ctx context.Context, body anthropic.OrganizationPluginMarketplaceValidateArchiveParams) (*anthropic.PluginMarketplaceValidationReport, error)
client.Organization.PluginMarketplaces.ValidateRepository(ctx context.Context, body anthropic.OrganizationPluginMarketplaceValidateRepositoryParams) (*anthropic.PluginMarketplaceValidationReport, error)
```